`reply.stop_reason` is the field that a tool-use loop tests in the Anthropic Rust SDK (beta). As long as it equals `Some(StopReason::ToolUse)`, the code appends Claude's reply, appends the tool results as a user message, and sends the parameters to the Claude API again. Once the loop ends, `reply.text()` gives the final answer.

```rust
while reply.stop_reason == Some(StopReason::ToolUse) {
    let results = reply
        .tool_uses()
        .map(|call| {
            let GetWeather { city } = call.parse_input()?;
            Ok(call.result(format!("It's sunny in {city}")))
        })
        .collect::<anthropic::Result<Vec<_>>>()?;
    params = params
        .add_message(reply)
        .add_message(MessageParam::user(results));
    reply = client.messages().create(&params).await?;
}
println!("{}", reply.text());
```